The federation rule named in `ANTHROPIC_FEDERATION_RULE_ID` does double duty for `setup init`, the MCP tunnels setup command on Claude Platform (research preview). Besides taking part in Workload Identity Federation authentication, it is where the setup component derives the service account from. As a result, `setup init` does not require a separate `ANTHROPIC_SERVICE_ACCOUNT_ID` environment variable among its inputs.